Seven days ago, the administrator of a community health foundation sent Claude invitations to all staff. She has been asking people in the hallway whether they've logged in and keeping a tally on a sticky note.

Claude's own pages give her the answer, and a week after invitations go out is the recommended time to check them on a Team or Enterprise plan. The first stop is Organization settings > Members, where she resends every invitation that is still pending. Those pending invitations already take up seats. The second stop is Analytics, which opens from her user menu and shows who has started using Claude. Members tells her who hasn't joined yet, and Analytics tells her who has begun, so the sticky note can go.